**Upstream MCP server uses a cert from our internal CA**

*I switched one route in the MCP tunnel proxy from `http://` to `https://`. Anything else to configure?*

Yes, give the proxy a trust anchor, meaning a CA it can validate the upstream certificate against. Out of the box it has none: `upstream.tls.ca_file` has no default, and `upstream.tls.include_system_cas` is `false`.

For `https://` upstream routes, set at least one of them:

- `upstream.tls.ca_file` points to a CA bundle for validating upstream TLS. Put your internal CA there.
- `upstream.tls.include_system_cas` makes the proxy also trust the system CA bundle.

"At least one" means both may be set together. Routes are upstream URLs of the form `scheme://host:port`, and MCP tunnels on Claude Platform are in research preview.